**Briefing: what starts the code-review skill, and the safety checks behind it**

*Subject.* The code-review skill is part of the Engineering plugin in Anthropic's GitHub repository anthropics/knowledge-work-plugins.

*Triggers.* According to the skill's description, it applies when a user supplies a PR (pull request) URL or a diff, or says something like "review this before I merge" or "is this code safe?". It also applies when someone is checking a change for N+1 queries, injection risks, missing edge cases or error handling gaps.

*Injection risks and related threats.* The skill's security checklist begins with SQL injection, XSS (cross-site scripting) and CSRF (cross-site request forgery). It continues with authentication and authorization flaws, secrets or credentials in code, insecure deserialization, path traversal and SSRF (server-side request forgery).

*Missing edge cases and error handling gaps.* These two triggers correspond to items on the correctness checklist. The edge cases it names are empty input, null and overflow, and its error item covers both handling and propagation. The same checklist includes race conditions and concurrency issues, off-by-one errors, and type safety.

*Remaining scope.* N+1 queries, the other named trigger, fall under performance. Security, performance and correctness are the three areas in the first sentence of the skill's description, "Review code changes for security, performance, and correctness", and maintainability is the fourth dimension the skill reviews.